**Q: Do I have to write `.mcp.json` by hand to share an MCP server with my team in Claude Code?**

No. Pass `--scope project` to `claude mcp add`, and Claude Code handles the file for you, creating `.mcp.json` at the project root or updating the existing one. For an HTTP MCP (Model Context Protocol) server named `shared-server`:

```bash
claude mcp add --transport http shared-server --scope project https://example.com/mcp
```

The file then has this standardized format:

```json
{
  "mcpServers": {
    "shared-server": {
      "type": "http",
      "url": "https://example.com/mcp"
    }
  }
}
```

Project scope means the server loads only in this project. Check the file into version control so your teammates receive the same definition.